**What do we permanently lose during a Compliance API pause?**

*My manager asked what the real downside is if the Compliance API stays off for a month. I can live with things being unavailable for a while. What never comes back?*

Two things. The first is new Activity Feed activity: the feed of organization-wide events records nothing new while the Compliance API is off. The second applies to Claude Enterprise organizations, where local session transcript content isn't captured during that time. In both cases the data is never captured in the first place, so it can't be recovered later, and turning the Compliance API on again only resumes recording from that moment. Your month would remain a gap in both. Activity Feed events from before the pause aren't deleted.